**Q: I'm new to the Claude Compliance API. What can I actually do with a single document that lives in a project?**

You can read it, look up its metadata, or delete it. The Claude Compliance API has three endpoints for project documents, all built on the path `/v1/compliance/apps/projects/documents/{document_id}`:

```
GET    /v1/compliance/apps/projects/documents/{document_id}
GET    /v1/compliance/apps/projects/documents/{document_id}/metadata
DELETE /v1/compliance/apps/projects/documents/{document_id}
```

The first, "Get project document content", returns detailed information about the document along with its text. The second, "Get project document metadata", describes the document and leaves out the content body. The third, "Delete project document", deletes it for compliance purposes. In each case, `{document_id}` is the placeholder for the identifier of the document you want.